**Adding a rule to a chat that is already running**

A tutoring app built on Claude Opus 5.6 wants shorter replies starting today, including for students who are halfway through a lesson. For those students, the app appends the rule as a new message in the existing conversation. Students who open a fresh lesson get the rule in an updated system prompt. The split exists because rewriting the system prompt of a started conversation risks a 400 error from the Claude API, caused by failing the prefix check.